**Q: `AwsBackend.fromEnv()`: what does it pick up, and is it GA?**

It picks up two things: the `ANTHROPIC_AWS_WORKSPACE_ID` environment variable, and the AWS default region/credential chain. As for status, the Anthropic Java SDK's integration with Claude Platform on AWS is available in beta.

`AwsBackend` is the backend class for Claude Platform on AWS and ships in `com.anthropic:anthropic-java-aws`, which you add alongside `anthropic-java`. Create it with `AwsBackend.fromEnv()` or `AwsBackend.builder()` and give it to the client:

```java
AnthropicClient client = AnthropicOkHttpClient.builder()
    .backend(AwsBackend.fromEnv())
    .build();
```

Amazon Bedrock is a different integration, with its own artifact (`anthropic-java-bedrock`) and its own backend classes.